The `data` object of an encryption key or storage event in Claude Platform organization webhooks (beta) has three fields: `type`, `id` and `organization_id`.

```json
"data": {
  "type": "external_key.failed",
  "id": "ekey_011CZkZFr7KpXc4nMgSvQh3w",
  "organization_id": "org_011CZkZBj9RsYd3wNcHvKq6t"
}
```

An `external_key.*` event leaves out the workspace because several workspaces can use one customer-managed encryption key. An `external_storage.*` event gives no reason for the failure of the customer-owned bucket and doesn't list the workspaces that use it.